**How to migrate beta user profile code to Anthropic C# SDK 13.18.0**

Version 13.18.0 of the Anthropic C# SDK (2026-12-07) reshaped the beta user profiles resource. It stopped sending a beta value (the string that selects a beta feature or format) by default, and its fields became those of the generally available resource plus `policy_attestations`. The enrollment URL method stayed.

1. **Replace the removed fields.** The release dropped three fields, along with the type that belonged to `trust_grants`:

   | Removed | Use instead |
   |---|---|
   | `trust_grants` | `programs` |
   | `external_id` | `external_user_details.reference_id` |
   | `external_user_onboarded_at` | `external_user_details.onboarded_at` |

2. **Delete old beta values.** Passing `user-profiles-2026-08-18` or `user-profiles-2026-09-04` returned the corresponding older format, which the 13.18.0 types do not describe.

3. **Opt in for attestations.** Both reading and writing `policy_attestations` required the beta value `platform-efs-attestation-2026-11-05`. Each value was an object, and null withdrew it.

4. **Call the eligibility list methods without extra setup.** The new list, retrieve and download methods sent `platform-efs-attestation-2026-11-05` themselves, and they came with typed errors.

5. **Adopt the enforcement additions where useful.** Besides `programs`, profiles gained `enforcement_status` and `enforcement_actions`, and listing gained a filter on enforcement status.

6. **Review nearby workspace and analytics code.** The same release let callers filter the workspace list by `user_profile_ids`, introduced the `storage_capacity_reached` error code on workspaces, and added `plugin_id` to organization skills analytics.